"Review earlier work" is ruled out as a next step; a student whose prior-grade content is not yet secure is instead pointed to a prior standard identified by its code. That case is called a prerequisite gap, as opposed to an on-grade confusion, where the trouble lies in what the current standard itself demands. Either way, the recommendation specifies a task type, representation or sub-skill. Claude is given this rule for the teacher notes in Anthropic's `k12-check-for-understanding` skill.